**Troubleshooting: "I Can't Find My Country in Claude's List of Locations"**

**Symptom.** A person searches the Claude Help Center article "Where can I access Claude?" for a country and sees no match.

**Likely cause.** Some supported locations are written under a name or in a position that the reader did not expect.

**Fix for Southern Europe.** Cyprus appears as "Republic of Cyprus", among the R entries. North Macedonia is under N. Bosnia and Herzegovina is listed in full, and "Herzegovina" also has a line of its own. The other Southern European locations where Claude is accessible are Albania, Andorra, Croatia, Greece, Italy, Malta, Montenegro, Portugal, San Marino, Serbia, Slovenia, Spain and Vatican City.

**Fix for the Middle East.** Turkey is written "Türkiye (Turkey)", and the Emirates appear as "United Arab Emirates". Claude can also be used in Bahrain, Iraq, Israel, Jordan, Kuwait, Lebanon, Oman, Palestine, Qatar and Saudi Arabia.

**Fix for North and West Africa.** Côte d'Ivoire sits between Italy and Jamaica rather than with the C entries, and Cabo Verde comes right after Canada. Access in this region further covers Algeria, Benin, Burkina Faso, Egypt, Gambia, Ghana, Guinea, Guinea-Bissau, Liberia, Mauritania, Morocco, Niger, Nigeria, Senegal, Sierra Leone, Togo and Tunisia.

**General check.** Try both the local and the English form of the name, and scan beyond the expected letter, since the list is not strictly alphabetical.